**I was browsing Anthropic's anthropics/oncall-kit repository on GitHub and found `test-fixtures/corpus/threads/INC-2037.md`, where a bad build goes wide after a canary gets skipped. Is that a real outage someone had?**

No. The file's heading reads "INC-2037 — 2026-06-01 (FICTIONAL — test fixture)", and the incident, the engineer Kai Chen and the details are all made up. It is a short chat-style thread. An alerts-bot message reports `deploy-error-rate` firing at 02:24. Kai Chen first guesses a flaky canary and rejects that, then lists the investigation steps: error rate by release tag, a diff against the previous release, and the pipeline's canary results. The root cause is given as "canary skipped by pipeline bug; bad build went wide." The fix is a rollback and a repaired pipeline gate, with metrics back to baseline at +44m.